**A conversation between two engineers about the reach of Legacy ZDR**

*Priya:* Our wiki says the organization has Legacy ZDR with Anthropic. What does that promise?

*Tomás:* It stands for legacy zero data retention. After the Claude API sends back a response, Anthropic doesn't store the prompt or response at rest, except where needed to comply with law or combat misuse. The endpoints in scope are the Messages API and the Token Counting API.

*Priya:* Then anything I send to `/v1/messages` qualifies?

*Tomás:* No. You have to find each feature in Anthropic's feature eligibility table. A feature marked "No" is excluded even though it uses that endpoint. Code execution is one example.

*Priya:* My service also passes Claude's output to another company's tool.

*Tomás:* That hop is outside our arrangement. Legacy ZDR says nothing about data that third-party websites, tools, or other integrations process. Some of them may offer something comparable, but you need to review each service's practices yourself.

*Priya:* The analysts asked me about Claude for Excel.

*Tomás:* Tell them it isn't currently ZDR-eligible.

*Priya:* Are there exclusions that don't depend on the product?

*Tomás:* Flagged content and legal holds. Both fall outside Legacy ZDR coverage.

*Priya:* You said "currently" about Excel. Where do I check whether the list has changed?

*Tomás:* Read our contract terms or ask our Anthropic account representative. Those are where you get the latest word on which Claude products and features are ZDR-eligible.